**Managed settings and plugin refusals in Claude Code**

Managed settings are the settings an organization deploys for Claude Code, and some of them restrict plugins. When one of these restrictions refuses a command, Claude Code shows a policy message. Settings that cause such refusals include `blockedMarketplaces`, `strictKnownMarketplaces`, `disableSideloadFlags` and `disableCommandPluginSources`. The usual fix has two steps: work out from the message which setting is responsible, then ask the administrator for a change to that setting.